Priya maintains the build tooling at a small game studio. Before handing a project to a colleague, she wants to see which of the studio's agents have their writing tool switched on and what rule governs running it.

The Anthropic Terraform provider, which is in public beta and manages Claude Managed Agents resources as code, can show her this through its `anthropic_beta_agents` data source. The data source returns agents in `items`, and the configuration of the `write` tool sits at `items.tools.agent_toolset_20260401.configs.write`. Two attributes live there. `enabled` is a Boolean, and `permission_policy` is the permission policy for tool execution.

```hcl
data "anthropic_beta_agents" "studio" {}
```

Both attributes are read-only, so Priya reads them from the result and does not set them in this block. For each agent, `enabled` answers her first question and `permission_policy` answers her second.